**System message, user message, `tool_result`: three levels of trust**

System messages, user messages, and `tool_result` blocks (the blocks that return a tool's output) each suit a different kind of file in a Claude API request. A system message, on models that accept them, can hold an instruction file that only the operator controls; the file is loaded once, and each updated version is appended. A user message can hold a file that the user expects Claude to follow. A `tool_result` block is the only place for a file or stored memory that the user wouldn't expect Claude to trust, beginning with its first version.